Brainstorming is Step 2 for each document section in the doc-coauthoring skill, which Anthropic publishes in the anthropics/skills repository to guide Claude through co-writing documents. Claude generates 5-20 numbered options for what a section might include, with the count depending on that section's complexity. It looks for context the user shared that might have been forgotten, and for angles or considerations not yet mentioned. At the end it offers to brainstorm more if the user wants additional options.